**Q: Before I let anything touch my repo, can I get a dry run of the move to `claude-fable-5-2`?**

Yes. The `/claude-api` command takes a plain-language request, and Claude helps with the migration work. For a dry run, ask it to report what would break and tell it to leave your files alone:

```text
/claude-api list what breaks moving to claude-fable-5-2. Don't edit code.
```

That gives you the list of problems to review. When you want Claude to migrate the existing project to Claude Fable 5.2, use this form:

```text
/claude-api migrate this project to claude-fable-5-2
```

The first request only reports on breakage, while the second one performs the migration, so running them in that order lets you see the scope before any code changes.